`depth` and `path_prefix` are filters on `GET /v1/memory_stores/{memory_store_id}/memories`, the Claude Managed Agents request that lists memories. The `agent-memory-2026-07-22` beta header, added on July 2, 2026, made both stricter. `depth` accepted `0` or `1`, or could be omitted, and any other value returned a `400` error. `path_prefix` had to end with `/`, and it matched whole path segments where it had previously matched a substring. The older `managed-agents-2026-04-01` header was scheduled to adopt this list behavior on July 22, 2026.